**Why an eval sometimes starts without asking for trust**

A Claude Code plugin eval can begin without showing `Trust this plugin directory?` for three reasons. The directory may already be trusted from a previous answer to that question or from an interactive `claude` session. The target may be given as the name of an installed plugin or a skills-directory plugin. Or the `claude plugin eval` command (v2.1.269 and later) may include `--trust-plugin`, a flag reserved for plugins you'd be willing to run on your own machine.